Within Step 4, the skill-creator guide of Anthropic's plugin-dev plugin begins implementing a Claude skill with its reusable `scripts/`, `references/` and `assets/` files. This work may require user input. For a `brand-guidelines` skill, for instance, the user may need to provide brand assets or templates for `assets/`, or documentation for `references/`. The guide also says to delete example files and directories that the skill does not need, because the initialization script creates them to demonstrate structure and most skills won't need all of them.